**Q: How do I make the embedded Zoom meeting component in my web app talk to the government version of Zoom?**

Both settings go into `client.init()`. The embedded option is Component View in the Zoom Meeting SDK for Web, and the government service is Zoom for Government (ZFG). Create the client with `ZoomMtgEmbedded.createClient()`, then pass `assetPath` set to the ZFG asset URL and `webEndpoint` set to `'www.zoomgov.com'`. The asset path ends in `/lib/av` and contains a `{VERSION}` placeholder. This is the code in the Zoom plugin's web reference, in Anthropic's knowledge-work-plugins repository:

```javascript
const client = ZoomMtgEmbedded.createClient();
client.init({
  assetPath: 'https://source.zoomgov.com/{VERSION}/lib/av',
  webEndpoint: 'www.zoomgov.com'
});
```